The 72-hour write limit in Enterprise Frontier Safeguards (EFS) determines when data is gone for good. On Claude Models on Google Cloud (Google managed), where EFS is in beta, retained prompts and responses are written to a Cloud Storage bucket in the platform's own project. A record that still can't be written after 72 hours is lost. When the bucket becomes unavailable, the platform should restore access to it and tell its Anthropic account team right away.